**Q: My Python web handler calls `client.beta.agents.create` and then starts a session on every incoming request. I figured agents were throwaway objects. Is that wrong?**

Yes. In Claude Managed Agents, an agent is persistent, reusable and versioned. Create it once during setup, store the ID that `agents.create` returns, and pass that ID to every later `sessions.create` call. The `agents.create` call should never be in the request path.

Your handler then only starts sessions:

```python
# stored_agent_id and stored_environment_id were saved during setup
session = client.beta.sessions.create(
    agent=stored_agent_id,
    environment_id=stored_environment_id,
    async_tools={"type": "enabled"},
)
```

Here `client` is an `anthropic.Anthropic()` instance from the Anthropic Python SDK. One stored agent serves all the sessions that follow.